Order taking is a MyChatBot feature that lets a business's AI sales agent complete an order inside the customer conversation. Once it is turned on, the agent collects what it needs, namely the customer's name, phone and delivery address, and records the order rather than handing the customer to a human. The MyChatBot connector for Claude includes the tools `enable_order_taking` and `disable_order_taking`.